**rmcp: client only, stdio to a subprocess. Which Cargo features?**

Turn off the default features and list three explicitly. This is the declaration that the Rust Model Context Protocol (MCP) client tutorial (docs version 2026-07-28) puts under `[dependencies]` in `Cargo.toml`:

```toml
rmcp = { version = "3.4", features = [
    "client",
    "transport-io",
    "transport-child-process",
], default-features = false }
```

`rmcp` is the Rust MCP SDK. With `default-features = false` and the features `client`, `transport-io` and `transport-child-process`, only the client half of the crate is enabled, running over a child-process stdio transport. That matches a program that connects to a Python, Node.js, or executable MCP server and does not act as a server itself.